**Q: What is Panther, and how is it connected to Claude?**

Panther is a security monitoring platform for the cloud. It launched AI capabilities powered by Claude in Amazon Bedrock, the AWS service through which Panther's customers reach Claude models. The integration lets security teams apply Claude's reasoning directly to their detection and response workflows. Anthropic's customer case study on Panther says the aims are to accelerate investigations, enhance signal clarity and drive faster, more accurate decisions. It profiles Panther as a small cybersecurity company located in North America, lists the product used as the Claude Platform, and names AWS as the partner.